**Control fields of `SyncHookJSONOutput` (Claude Agent SDK, Python)**

`SyncHookJSONOutput`, the synchronous return type for hook callbacks in `claude-agent-sdk`, defines three control fields, none of them required. `continue_` is a boolean that says whether to proceed and defaults to `True`. `stopReason` is the string message used when continue is `False`. `suppressOutput` is a boolean that exists in the type but has no effect.

```python
continue_: NotRequired[bool]  # Whether to proceed (default: True)
suppressOutput: NotRequired[bool]  # Has no effect
stopReason: NotRequired[str]  # Message when continue is False
```